**Briefing: the breaks that CI misses in the Anthropic Terraform provider**

REVIEW.md in anthropics/terraform-provider-anthropic names five classes of breaking change: a configuration that is no longer valid, the same configuration planning differently, existing state that no longer reads or reads as something else, the same plan applying differently, and rising requirements. It presents its lists as examples, and any change that leaves an existing user worse off counts. This briefing covers the last two classes.

**The same plan applies differently.** According to REVIEW.md, nothing in CI sees this class, so users meet it in production. It includes:

- a value sent to a different API field or endpoint, or a request body whose shape changed;
- changed credential and endpoint resolution, meaning the precedence among `api_key`, `auth_token`, `profile` and the `ANTHROPIC_*` variables, a variable no longer read, base URL handling, or a check added or dropped on which organization or workspace the credentials act in;
- `Delete` ceasing to treat a 404 as done;
- `Read` ceasing to drop a resource that is gone.

**Requirements rise.** This class concerns what a user needs in order to obtain and run the provider. It covers the minimum Terraform version or plugin protocol (`terraform-registry-manifest.json`), the registry address and the platforms in the release build. A dependency bump belongs here when it changes behaviour on the wire.

**Why reviewers look for these first.** The repository reviews every pull request for breaking changes before anything else. People apply configurations and state written months earlier, with nobody watching, gated on `terraform plan -detailed-exitcode`, and REVIEW.md calls compatibility the thing the repository can least afford to get wrong.